Pressing Cmd+K is meant to focus global search, and "+ Create" is meant to open the modal for creating an issue, in the header of the Canopy project management app. That header also carries a leaf logo, a dropdown for switching projects, an avatar menu and a notifications bell that merely reserves room for a future feature. It is 56px tall, fixed and sticky, colored #1B4332 (forest green) with white text. The design is the top navigation in prompts/canopy/BUILD_PLAN.md, from Anthropic's archived repository anthropics/riv2025-long-horizon-coding-agent-demo.